**Checking `async_tools` before answering calls**

`async_tools` (Java, PHP: `asyncTools`; C#, Go: `AsyncTools`) is a field on the Claude Managed Agents (beta) session response. Code that handles a session it didn't create checks this field to select how it answers tool calls. In Python, a session created with the setting turned on shows it like this:

```python
print(session.id, session.async_tools.type)  # sesn_01... enabled
```

The code should tolerate a `type` (C#, Go: `Type`) or a field inside `async_tools` that it doesn't recognize.